A `thinking_delta` event whose `thinking` string is empty has a use for streaming clients of the Claude API. During Claude's thinking, the API sends textless events of this kind, among others, so that the stream stays open. Their arrival can serve as the activity signal for a timeout. When a client or a proxy gives up while waiting for text, there are two remedies: restart its timer whenever any event arrives, or configure a longer timeout.